An eval of a Claude app may run on a model that the report's full viewer has no built-in price for. Cost in the `/claude-api build-eval` workflow comes from each row's model and token usage, with tokens written to the cache counted at 1.25 times the input price, so the missing rates have to be provided. The fix is a map in the eval's `_state.json`, keyed by model id with `in` and `out` values, written as `prices: {model_id: {in, out}}`.